An organization that manages Claude Code wants its controls to hold when users install their own mods, the extensions that run hooks like `skill.prompt`. On October 14, 2026, version 2.1.299 improved enforcement against such user-installed mods in three areas: organization MCP tool names, managed hooks and managed permission rules.